A museum's audio-guide team is building a C# backend in which visitors photograph an exhibit and Claude answers with references to catalog entries. The backend will also insert new instructions partway through a visit and inspect HTTP headers while debugging. The lead assumed features like these must need the beta client and began converting everything to `Beta` types.

No conversion is needed. In the Anthropic C# SDK, vision (image input), citations, search results, mid-conversation system messages, and request and response headers are all non-beta features of Claude Platform. They are used through `client.Messages.*`.

The backend therefore keeps `using Anthropic.Models.Messages;` along with types such as `MessageCreateParams`, `UserMessageParam` and `ContentBlock`. The other path, `client.Beta.Messages.*` with `Anthropic.Models.Beta.Messages`, is for features behind an `anthropic-beta` header, such as context editing.